**`navigation_refused` entries**

`navigation_refused` is the TypeScript entry type for a navigation that a driver's request hook blocked. Python uses a class for it:

```python
anthropic.tools.browser.BetaNavigationRefused()
```

```typescript
{ type: "navigation_refused" }
```

In the SDKs' beta browser toolset, add one entry to `state_changes`, in the driver's state report, for every blocked navigation. Claude reads one line covering all of them, and no URL appears in that line.